**Letting bundlers drop unused Anthropic TypeScript SDK code**

Bundlers gained the ability to leave out unused parts of the Anthropic TypeScript SDK through two performance improvements in release 0.126.0, dated 2026-09-15. Unused classes could be dropped because the release marked classes as pure. Whole modules that went unused could be dropped because of a setting the release added, `"sideEffects": false`.